ONCALL.md, the policy template in Anthropic's On-Call Kit, limits when Claude may call an incident stale, meaning open but apparently abandoned. If Claude's checks can't see the incident's actual symptom, it is told not to use the label. A healthy proxy covers only the path it measures: "checkouts are flowing" proves the checkout path, not the whole payment provider. The template also requires that every "looks stale" nudge carry its one-line evidence, for example "thread quiet 26h; merges flowing; no related alerts".